A student named Rafael writes his first MCP client for a slow image-processing server. Right after sending a request, his loop starts asking whether the work is done, and a reviewer questions the timing.

The standard and recommended approach in the Model Context Protocol proposal SEP-1686 (Tasks, created 2025-10-20) is to wait for the `notifications/tasks/created` notification before beginning to poll. That notification is the server's signal that the task, a piece of work queried by task ID, is ready for polling. Rafael should send the request, wait for the notification, and only then call `tasks/get`. Proactive polling without it is a fallback for constrained environments only, such as sHTTP where the client or server lacks SSE stream support.

The advice describes the experimental tasks feature of the `2025-11-25` specification; the draft specification moves tasks into the `io.modelcontextprotocol/tasks` extension (SEP-2663).